**When a generated file was made, its type and its size**

Three common questions about a file that the assistant made through tool use are answered by the Claude Compliance API metadata call, `GET /v1/compliance/apps/chats/generated-files/{claude_gen_file_id}`. How large the stored file is, counted in bytes, is the number in `size_bytes`. The stored file's MIME type is in `mime_type`. The time of creation, formatted as a date-time, is in `created_at`. Any of these may come back null, since each is filled in only when available.